To find a file in Confluence Cloud by `filename`, `mediaType` or `status`, pass those params to `GET /api/v2/attachments`, which covers all attachments visible to you. Moving one to trash is done with `DELETE /api/v2/attachments/{id}`, where `purge` is the available param. For details about a single file, including a `downloadLink` or `_links.download` value that needs the site's `/wiki` root (`${CONFLUENCE_BASE}`) put in front of it, the confluence-api skill of Anthropic's claude-tag-plugins repository lists the metadata call `GET /api/v2/attachments/{id}`. The skill marks those `/download/attachments/...` links as deprecated.